**Seeing which hosts a Claude Tag Bundle can reach**

Priya administers Claude Tag for a logistics company. A colleague asks her which websites one of their Bundles is permitted to reach, and she has been answering from an old spreadsheet that nobody trusts anymore.

The Claude API has a beta organization endpoint for this question, called List Bundle Domains. Given one Claude Tag Bundle, it returns the hosts that the Bundle allows or blocks. The entries are sorted by their `created_at` timestamp with the newest first, so recently added entries appear at the top of the first page.

Priya sends `GET /v1/organizations/claude_tag/bundles/{bundle_id}/domains` with the Bundle's identifier in the path, and she reads the current entries from the response. The endpoint covers one Bundle per call, so she repeats the request for each Bundle that she wants to check.